**A Claude Code deprecation reversed by community feedback**

Community feedback was the reason Claude Code 2.0.32 gave for undoing a deprecation announced in 2.0.30. The earlier version had steered users toward five alternatives: `--system-prompt-file`, `--system-prompt`, `--append-system-prompt`, CLAUDE.md and plugins. The feature those alternatives were meant to replace, and which 2.0.32 un-deprecated, was output styles, whose options appear under `/output-style`.